**Q: I've always thought that an MCP client and server swap capabilities once when they connect and then remember them. Is that how the 2026-07-28 protocol works?**

Not for the client side. In Model Context Protocol (MCP) version `2026-07-28`, the client declares its capabilities on every request, in the `io.modelcontextprotocol/clientCapabilities` field of `_meta`. The protocol is stateless, so the server infers nothing from previous requests. The server, for its part, returns its own `capabilities` object from `server/discover`, for example:

```json
"capabilities": {
  "tools": { "listChanged": true },
  "resources": {}
}
```

Together, these declarations tell each party which primitives the other can handle (tools, resources, prompts) and whether change notifications are available. As a result, unsupported operations are never attempted.